Nadia organizes outdoor events and her web developer, working in TypeScript, wants the planning assistant to report the temperature at a venue. He asks for the smallest complete outline of a function Claude can call.

A custom tool in the TypeScript Claude Agent SDK fits. He imports `tool` and `createSdkMcpServer` from `"@anthropic-ai/claude-agent-sdk"` and `z` from `"zod"`. The `tool()` helper takes a name, a description, a Zod input schema and an async handler, and `createSdkMcpServer` wraps the result in an MCP server that runs inside the application.

```typescript
import { tool, createSdkMcpServer } from "@anthropic-ai/claude-agent-sdk";
import { z } from "zod";

const getTemperature = tool(
  "get_temperature",
  "Get the current temperature at a location",
  {
    latitude: z.number().describe("Latitude coordinate"),
    longitude: z.number().describe("Longitude coordinate")
  },
  async (args) => ({ content: [{ type: "text", text: "..." }] })
);

const weatherServer = createSdkMcpServer({
  name: "weather",
  version: "1.0.0",
  tools: [getTemperature]
});
```

He fills in `"..."` with real data, then passes `weatherServer` to `mcpServers` in `query()` so Claude can call it.